A chart that lays a tradeoff out in space, with all of its dimensions showing together, depends on how the request to Claude is worded. In a grant-planning chat on Claude.ai, the phrase "long shots for big money versus safer bets" produces that kind of visual because it spells out what is being traded against what. The practice behind the phrase is to name the tension directly in the prompt.